Whether a Zoom Meeting SDK signature carries the attendee role or the host role is decided by the app's own business logic. The choice is expressed as a number: `0` means attendee and `1` means host. In the Android Meeting SDK reference of the Zoom plugin for Claude (anthropics/knowledge-work-plugins, `partner-built` folder), that number goes in `ZOOM_ROLE`, a variable the reference marks as required.